Before a release, a QA analyst at an online retailer wants to know which of the team's agents have been edited since they were first created and which are still untouched.

The `version` attribute answers that. In the `anthropic_beta_agents` data source of the Anthropic Terraform provider, each entry in `items` carries `version`, a read-only Number holding the agent's current version. It starts at 1 and increments when the agent is modified. An agent showing a number above 1 has therefore been modified since it was created.

```hcl
data "anthropic_beta_agents" "all" {}

output "modified_agents" {
  value = {
    for a in data.anthropic_beta_agents.all.items :
    a.id => a.version if a.version > 1
  }
}
```

The output maps each modified Claude Managed Agents agent's `id` to its current version.